**Pointing at one exact version of a skill in the Claude API**

Pinning a reference to one version of a skill and addressing that version in a URL path both rely on the same unique value in the Claude API. The Delete Skill Version endpoint, for instance, takes it as the `version` path parameter (unless the `skills-2025-10-02` beta header is present, in which case a Unix epoch timestamp is used) and reports it back as `skill_version_id`. That value is the Skill Version's id.